"What do I actually have to decide to define an agent?" asks a new engineer on a team that makes lesson-planning software for teachers. He has a blank notes file and worries that he will overlook part of the setup.

For Claude Managed Agents (beta), the visual agent builder in the Claude Console answers that question by walking him through each field of an agent definition:

- **Model and system prompt:** he picks a model and writes the system prompt in a full-width editor.
- **MCP servers:** he adds remote servers by URL.
- **Tools:** he extends the agent with a pre-built agent toolset and MCP tools.
- **Skills:** he attaches Anthropic skills or custom skills from his organization's library.

Because the builder presents these fields in turn, he can draft the lesson-planning agent's whole definition in the browser before he writes code.